# Pre-migration checklist: taking a Claude Mythos Preview agent to Google Cloud

Use this list when an agent calls Claude Mythos Preview through the Messages API on the Claude API, relies on task budgets, and is headed for Claude Models on Google Cloud. A task budget is a beta, advisory token count that the model paces its agentic loop against.

1. **Record the starting point.** The Claude API has the widest task budget coverage, fifteen models: Claude Fable 5.2, Claude Mythos 5.2, Claude Fable 5.1, Claude Mythos 5.1, Claude Fable 5, Claude Mythos 5, Claude Mythos Preview, Claude Opus 5.6, Claude Opus 5.5, Claude Opus 5, Claude Opus 4.8, Claude Opus 4.7, Claude Sonnet 5.6, Claude Sonnet 5.5 and Claude Haiku 5.5.

2. **Note what does not carry over.** Claude Mythos Preview is listed for task budgets on the Claude API alone. Google Cloud omits it, and so do Claude Platform on AWS and Microsoft Foundry.

3. **Pick a replacement from the destination's fourteen.** The Anthropic managed and Google managed offerings on Google Cloud share one list: Claude Mythos 5.2, 5.1 and 5; Claude Fable 5.2, 5.1 and 5; Claude Opus 5.6, 5.5, 5, 4.8 and 4.7; Claude Sonnet 5.6 and 5.5; and Claude Haiku 5.5. Microsoft Foundry (hosted on Anthropic) has that same list.

4. **Resize the budget.** Run representative tasks on the new model without `task_budget`, start at the 99th percentile of per-task token spend, and adjust from there. A `total` under 20,000 tokens returns a 400 error.

5. **Stay put if the model is fixed.** An agent that needs both Claude Mythos Preview and task budgets has the Claude API as its only listed platform.